**Keeping a customer's ID when they start paying directly**

A survey-analysis product stores a customer identifier like `uprof_01HV9Z` across its database and reports. A market-research client now wants to pay for Claude usage from its own organization, and an engineer has started drafting a migration to swap in a fresh identifier everywhere.

The migration can be dropped. That identifier belongs to a user profile, a record in the developer's Claude organization that stands for one customer, and Linked billing (beta on the Claude API) accepts a profile that already exists. After the client approves the OAuth app and the profile is linked, its ID stays the same and so does its usage history. The exception is an archived profile, which can't be linked. A profile can also link to only one customer organization within the app.